**How much each category gains without official brand documents**

Call transcripts and similar CONVERSATIONAL material gain the most trust when a company has no official brand documentation, moving from 0.6 to 0.85. OPERATIONAL material such as templates goes from 0.8 to 0.9, CONTEXTUAL background material from 0.3 to 0.4, and STALE, outdated content from 0.1 to 0.2. The AUTHORITATIVE weight holds at 1.0. These replacement multipliers take effect only if discovery finds zero AUTHORITATIVE sources, and they are the adjusted trust weights of adaptive scoring in discover-brand, a skill of the Brand Voice plugin that Tribe AI built for Claude Cowork.